Adding up daily distinct counts would count the same user more than once, so a range report on connectors avoids summing them wherever overlap is possible. Such a field is instead recomputed exactly over the window, given approximately (typical error under 2%), or returned as null; only creation-event counts, whose daily values cannot overlap, use an exact per-day sum. Ordinary addable counters are simply totaled across days. These rules govern rollup mode, which `starting_date` enables on the Claude API's beta Get Connector Usage endpoint, `GET /v1/organizations/analytics/connectors`, for Claude Enterprise organizations using a `read:analytics` key.